# Recipe: Asking Many Questions About One Long Report

A Python loop that sends many questions about the same report to Claude Opus 5.6 needs a stable cached prefix and a policy for failed Claude API calls.

**Keep the prefix fixed.** Prompt caching matches on identical leading bytes, so load the report once and mark it with `cache_control`. If `cache_read_input_tokens` stays at zero as the loop repeats, something is changing the prefix. Check the system prompt for `datetime.now()` or a UUID, then check for unsorted `json.dumps()` output and for a tool list that differs between calls.

**Requeue two kinds of failure.** For `anthropic.RateLimitError`, pause for the seconds given in the `retry-after` header, with 60 as the fallback. For `anthropic.APIStatusError` with a status of 500 or more, the server failed and the question can be retried later.

```python
system = [{"type": "text", "text": report, "cache_control": {"type": "ephemeral"}}]
retry_later = []

for q in questions:
    try:
        response = client.messages.create(
            model="claude-opus-5-6",
            max_tokens=16000,
            system=system,
            messages=[{"role": "user", "content": q}],
        )
        print(response.usage.cache_read_input_tokens)
    except (anthropic.BadRequestError, anthropic.AuthenticationError,
            anthropic.PermissionDeniedError, anthropic.NotFoundError):
        raise
    except anthropic.RateLimitError as e:
        time.sleep(int(e.response.headers.get("retry-after", "60")))
        retry_later.append(q)
    except anthropic.APIStatusError as e:
        if e.status_code >= 500:
            retry_later.append(q)
        else:
            print(f"API error: {e.message}")
    except anthropic.APIConnectionError:
        print("Network error. Check internet connection.")
        break
```

The loop groups the first four classes, but the sequence is the full Anthropic Python SDK pattern: `BadRequestError`, `AuthenticationError`, `PermissionDeniedError`, `NotFoundError`, `RateLimitError`, `APIStatusError`, then `APIConnectionError`. The SDK also retries some failures by itself with exponential backoff, twice by default, as set by `max_retries`.